**`build-and-publish.yml`**

`build-and-publish.yml` is the reusable workflow in the anthropics/claude-agent-sdk-python repository that carries out a release of the Claude Agent SDK for Python. It builds platform-specific wheels (prebuilt Python packages) on 5 OS targets and publishes to PyPI. It also updates the version files, generates a changelog entry using Claude, pushes to `main`, and creates both a git tag and a GitHub Release.